**Questions and answers: measuring Auto in unified Claude**

Auto is the beta model router that Enterprise plan organizations can enable in the new unified Claude experience to pick a model and effort level per chat.

**Where do I see how the organization uses it?**
Go to Analytics and select "Auto model" in the sidebar. Allow up to a couple of days after enabling Auto for usage and cost data to arrive. Some organizations don't have Analytics for Auto.

**What does the page report?**

| Area | Content |
|---|---|
| Adoption | Share of members using Auto and share of their chats running on it, week by week |
| Model mix | Share of chats on Opus, Sonnet, Haiku, and other models versus the 30 days before Auto, plus which models Auto picked and which members picked |
| Cost | Change in usage and spend per member since Auto was turned on |
| Member feedback | Summarized results of the optional survey that admins can send to end users |

**What cost change is normal?**
The router is roughly cost neutral overall, though results differ by organization. Total spend across organizations was about even in Anthropic's testing. Organizations that defaulted to less intelligent models, or tended to select them, tended to pay slightly more.

**Can members check their own numbers?**
Yes, if Member analytics is on. Settings > Usage lists how many of their chats used Auto over the last 30 days and what Auto picked.

**How do we tell Anthropic what works?**
Scroll to the bottom of the Auto model page in Analytics and use the box that asks "How is Auto working for your organization?"